**Q: During Linked billing approval, does Anthropic show a "you're all set" page at the end? I'm deciding whether our app needs its own success message.**

Anthropic shows no such page. Once the customer clicks **Link and authorize** on the last screen of the approval page at `auth.claude.com`, the browser returns to your app, with no confirmation screen in between. This is how Linked billing behaves in the Claude Platform OAuth beta.

Since your app is the next thing that the person sees, a success message of your own is worth adding. Separately, Anthropic emails the customer organization's Admin and Billing members when the connection is made, but that's an email and not a step in the browser flow.